`[verify]` is the tag that the policy-redraft skill, in the regulatory-legal plugin of anthropics/claude-for-legal, tells Claude to carry through into its markup. It applies to any effective date, threshold, citation or requirement that came from model knowledge or from an unverified source. The skill specifies that such items are tagged in the redraft itself, and that tagging them only in the accompanying memo is not enough.